**Step 1 of EFS storage on Google Cloud Storage: organization policies**

"Check your Google Cloud organization policies" is the first step in setting up customer-owned storage on Google Cloud Storage for Enterprise Frontier Safeguards (EFS), which is in beta. The step confirms two things about the policies in your Google Cloud organization: they let the setup file create its resources, and they let that file give Anthropic access to your bucket. The setup file is a Terraform file that you download from the Claude Console. Creating and testing the bucket is the second step and follows this check.